**Will a hand-written fix survive?**

A freelance .NET developer has tracked down a bug in the client library that she uses to call the Claude API, and she has a small patch ready. Then she learns that much of the library is produced by a tool, and she wonders whether her edit will be wiped out the next time that tool runs.

CONTRIBUTING.md in the GitHub repository anthropics/anthropic-sdk-csharp answers this. Most of the Anthropic SDK for C# is generated code, meaning that a generator writes it. Modifications made by hand are persisted between generations, so her patch would stay. The guide attaches a warning: such modifications "may result in merge conflicts between manual patches and changes from the generator." She can edit the code directly, knowing that a later generator change may conflict with her patch.